Aisha is building a request in her team's HTTP client to stop a memory-reorganization job. The URL is filled in, but the headers tab is empty and she doesn't know what belongs there.

For the Cancel a Dream endpoint of the Claude API (`POST /v1/dreams/{dream_id}/cancel`, part of the research-preview Dreams API), three optional headers are accepted. `anthropic-version` is a string, `anthropic-beta` is an array of beta names, and `anthropic-workspace-id` is a string. A dream is the asynchronous job that she wants to stop. The example requests for this endpoint send the first two with these values:

```
anthropic-version: 2026-10-21
anthropic-beta: dreaming-2026-04-21
```

The Claude Platform on AWS example also sends `anthropic-workspace-id`. Aisha's request to `api.anthropic.com` authenticates with `Authorization: Bearer $ANTHROPIC_API_KEY`.